`Get*` and `List*`, the read wildcards in `AnthropicReadOnlyAccess`, `AnthropicInferenceAccess`, and `AnthropicLimitedAccess` on Claude Platform on AWS, expose settings and records as well as content. A principal can read agents, environments, vaults, webhooks, every user profile in the account, registered encryption key ARNs and metadata, telemetry destinations, and the organization's usage and cost data. The organization's Activity Feed is readable too if the Compliance API is on. The wildcards never reveal vault credential secrets, webhook signing secrets, encryption key material, or telemetry destination header values.